`anthropic_beta_bedrock_agent`, the Anthropic Terraform provider resource for a Claude Managed Agents agent on Amazon Bedrock, accepts several optional descriptive and behavioral arguments. `skills` lists up to 20 folders of skills available to the agent. `metadata` stores up to 16 key-value pairs, with keys up to 64 characters and values up to 512 characters. `system` is the system prompt, and `description` says what the agent does.

```terraform
description = "A general-purpose starter agent."
metadata    = { foo = "bar" }
skills      = [{ sandbox_path = { path = "/workspace/skills" } }]
```